The Anthropic representative assigned to an agency answers questions about how long the agency's Claude for Government Web data is kept. Claude for Government Web is the retired web app that preceded the move to Claude Desktop connected to Claude for Government. Anthropic keeps its conversations, projects, and files so users can import them, and the representative is who to ask about the length of time.